Sending a message and only then starting to listen leaves a gap in Claude Managed Agents (beta): whatever the session emits in between is not delivered on the stream, because a stream covers only what happens after it opens. Reversing the two steps closes the gap. In TypeScript, await `events.stream` and then `events.send`, both under `client.beta.sessions`. The name of this pattern is stream-first.

```typescript
// 1. open the stream
const stream = await client.beta.sessions.events.stream(session.id);

// 2. send while the stream is live
await client.beta.sessions.events.send(session.id, {
  events: [
    { type: "user.message", content: [{ type: "text", text: "Review the auth module" }] },
  ],
});
```